**My wait loop on a Claude batch never exits**

*So I create a message batch with the Anthropic C# SDK, then spin on `while (batch.ProcessingStatus != "ended")` with a delay inside. It just runs forever. What am I missing?*

Your loop probably never refreshes `batch`, so it keeps testing the status that `Create` returned. The C# pattern for waiting on the Message Batches API is a polling loop that delays and then reassigns `batch` from `Retrieve`:

```csharp
while (batch.ProcessingStatus != "ended")
{
    await Task.Delay(TimeSpan.FromSeconds(60));
    batch = await client.Messages.Batches.Retrieve(batch.ID);
}
```

Each pass waits 60 seconds, fetches the batch's current state by its ID, and tests `ProcessingStatus` again. The loop exits when the status is `"ended"`, and the code after it reads the results with `client.Messages.Batches.ResultsStreaming(batch.ID)`.